**Q: Suppose two systems report different numbers for the same household during meeting prep. Does the Claude for Financial Advisors brief show both and let me sort it out?**

No. When two systems it pulled from disagree on a material fact, the plugin's `pre-meeting` skill tells Claude to stop and raise it with the advisor as a blocking question before the brief is finalized, instead of presenting both values. A larger gap brings in a further rule. If the figures differ by orders of magnitude for the same household, the Magnitude-Conflict Convention applies: Claude names the conflict and excludes the outlier's figures from every table and total, and does not quote them as evidence.